Text and light highlights take the color `#e6e6fa`, named Silver, in a purple-toned presentation theme that Anthropic includes in its theme-factory skill on GitHub (repository anthropics/skills). Soft accents in the same theme use `#a490c2`, named Lavender. Both assignments come from the color palette of the theme called Midnight Galaxy.